`GET /v1/organizations/spend_limits/{spend_limit_id}` and `GET /v1/organizations/spend_limits/effective` are the two read endpoints of the spend limits resource in Claude Enterprise's Spend Limits API. The first is addressed by a spend limit ID in the path. The second lists all current members, and each row holds the resolved limit, a `source` field naming the level that limit came from, and the member's period-to-date spend.